The Gaps section of the working chronology, produced by the chronology skill in Anthropic's claude-for-legal litigation-legal plugin, lists three kinds of omission. "Date ranges with no events" covers periods for which nothing was found. "Expected but missing" covers events one would expect to see documented but does not, such as "contract amendments between 2024-06 and 2025-03 — not produced". "Unreadable sources" covers document sources declared in CLAUDE.md that were not accessible in that run, such as "Everlaw production — no MCP connector; export needed".